A marketing team of six runs its week in Slack. One member has been asking an AI for help in a private window and pasting the answers back into the channel. Teammates can't see what was asked, two people have requested the same thing twice, and the manager keeps asking who is handling what.

The trouble is that shared work is being delegated privately. Claude Tag is Anthropic's product for work that belongs to a team. People tag Claude in Slack and delegate in the open, which keeps everyone in the loop. In place of the copy-and-paste routine, the team member would tag Claude in Slack with the request, where colleagues can follow it. Claude Academy (academy.claude.com) has free learning material on Claude Tag.